**Reference: connector categories and routes in the small-business plugin**

The connector-neutrality file of Anthropic's small-business plugin (`shared/connector-neutrality.md`) sorts connectors into ten categories. Connectors inside one category are peers, meaning that none ranks above another. Names appear alphabetically, the order that every multi-connector list in the plugin follows.

| Category | Connectors |
|---|---|
| Accounting ledger | MYOB, NetSuite, QuickBooks, Xero, Zoho Books |
| CRM | HubSpot, Monday.com, Salesforce, Zoho CRM |
| Lead data and enrichment | Apollo, Clay |
| Mail | Gmail, Microsoft 365 |
| Calendar | Google Calendar |
| Payroll | Gusto, QuickBooks Payroll |
| Payments | PayPal, Square, Stripe |
| Storefront and point of sale (holds orders and stock) | Shopify, Square |
| Files | Google Drive, Microsoft 365 |
| Support | Zoho Desk |

Two names appear in two rows. Microsoft 365 is listed under both mail and files, and Square under both payments and storefront.

Salesforce is in the table but arrives by its own route. Its Headless 360 server has a per-org address and OAuth client, so the owner adds it as a custom connector and it does not come through the plugin manifest. After it is added, it stands level with HubSpot, Monday.com and Zoho CRM.

A tool that is missing from the table is reached through `build-connector`. That route looks in the connector directory first and connects through Zapier otherwise. The new connector then joins its category as a peer, on the same footing as the listed ones.